**`claude rm --discard-unpushed` in Claude Code**

The `--discard-unpushed` option makes `claude rm` discard a background session's worktree together with its unpushed commits. Use it only when Claude Code's refusal message offers the discard, which versions before v2.1.260 never did, and only after confirming that you need neither the worktree, the commits nor any uncommitted changes. Copy the exact command that `claude rm` printed, which has this shape:

```bash
claude rm <id> --discard-unpushed <commit>@<worktree-id>
```

The agent view equivalent is pressing `Ctrl+X` twice on the session's row. Should Claude Code refuse once more, do what the new message says.